**`/etc/claude-code` on WSL**

`/etc/claude-code` is the system directory where Claude Code looks for `managed-settings.json` and `managed-settings.d/` on Linux and WSL. On WSL this directory is user-writable, a trait it shares with the Windows HKCU registry. When the Windows managed documents stand above `/etc/claude-code` in the ranking of managed sources is tied to the `wslInheritsWindowsSettings` setting, one of Claude Code's two managed control keys.